**Q: I want my Claude Code plugin to wrap `git`. If I drop a script called `git` in the plugin's `bin/`, it overrides the real one, right?**

No, the user's real `git` still wins. Claude Code adds a plugin's `bin/` directory to the `PATH` after the user's own entries, so the system command with that name is found first. That ordering means a plugin can't shadow `git`, `ls`, or any other system command. If you want Claude to run your wrapper, give it a name that doesn't collide with something already on the user's `PATH`, such as `team-git`. Claude can then run it as a bare command through the Bash tool while the plugin is enabled.